**Q: I've heard about the MCP events beta in Claude Code. Am I right that it lets Claude listen to any MCP server I have connected and react to whatever happens there?**

Not to any server. In the beta announced on December 15, 2026, Claude Code can subscribe to events from Model Context Protocol (MCP) servers that offer them, so a server has to provide events for there to be anything to subscribe to. For a server that does offer events, the reacting part of your picture holds: when an event arrives, Claude can act on it. The example Anthropic gives is a build finishing. The feature is an opt-in beta on the Pro, Max and Ultra plans.